**Can someone show me, in Python, how to change a Managed Agents agent's system prompt only if nobody else has modified the agent since I read it?**

Pass the version you read along with the new prompt. With the Python SDK and Claude Managed Agents (beta), where `agent` is the object you got back earlier:

```python
updated_agent = client.beta.agents.update(
    agent.id,
    version=agent.version,
    system="You are a helpful coding agent. Always write tests.",
)

print(f"New version: {updated_agent.version}")
```

The update lands only if the agent is still at `agent.version`; if not, you get a 409 error. After a successful change, `updated_agent.version` holds the new version number. Remove the `version=` argument and the same call becomes unconditional, applying at whatever version the agent has reached.